**Q: Who gave the Replit talk at Code with Claude in San Francisco, and what was it called?**

Michele Catasta, President & Head of AI at Replit, gave it. The session at Anthropic's Code with Claude event in San Francisco was titled "Evaluating and improving Replit Agent at scale," and Anthropic's Hannah Moran joined him. Catasta's part covered ViBench, the public vibe-coding benchmark from his team, and the offline/online evaluation loop behind Replit Agent. Moran's part was about the difference between evals (tests of model performance) that only look rigorous and evals that help teams adopt new models with confidence. The session's page on claude.com offers a recording.